Extensive thinking on Claude Opus 4.6 happens in some cases and has two costs: inflated thinking tokens and slower responses. Lowering the `effort` setting reduces overall thinking and token usage. The alternative is an explicit instruction that constrains the reasoning, such as this one:

```text
When you're deciding how to approach a problem, choose an approach and commit to it.
Avoid revisiting decisions unless you encounter new information that directly
contradicts your reasoning. If you're weighing two approaches, pick one and see it
through. You can always course-correct later if the chosen approach fails.
```